`if not vectordb.embeddings:` is the guard that the Claude Cookbook's Text to SQL guide (September 23, 2024) puts around schema loading in its Python notebook. Creating the guide's `VectorDB` object reads any embeddings already saved in `./data/vector_db.pkl`. The guard lets the schema be read and embedded only when that store is empty, so saved embeddings are reused and not recomputed.

```python
vectordb = VectorDB()
if not vectordb.embeddings:
    # build schema_data from the SQLite database, then:
    vectordb.load_data(schema_data)
```